# Reference: The Nine Issue Types in clean-data-xls

In Anthropic's anthropics/financial-services repository, the financial-analysis plugin includes clean-data-xls, a skill that tells Claude how to clean spreadsheet data. Its detection step lists nine kinds of issue, defined below.

**Whitespace.** Spaces that lead or trail a value, and double spaces.

**Casing.** Inconsistent capitalization in categorical columns, as when `usa`, `USA` and `Usa` all appear.

**Number-as-text.** Numeric values that are stored as text, along with stray `$`, `,` or `%` characters in number cells.

**Dates.** Mixed formats within a single column, for example `3/8/26`, `2026-03-08` and `March 8 2026`.

**Duplicates.** Rows that are exact duplicates, and near-duplicates whose differences lie in case or whitespace.

**Blanks.** Empty cells that sit in columns that are otherwise populated.

**Mixed types.** A column whose entries are not all of one type. The skill's example is a column that is 98% numbers but has 3 text entries.

**Encoding.** Mojibake, meaning garbled characters such as `Ã©` or `â€™`, and non-printing characters.

**Errors.** The spreadsheet error values `#REF!`, `#N/A`, `#VALUE!` and `#DIV/0!`.

Several definitions depend on the column around a cell. An empty cell counts as a blank issue when the rest of its column is populated, a date counts when its column mixes formats, and the casing check is aimed at categorical columns. Case and whitespace each appear twice in the list: once as issues in their own right, and again as the differences that mark two rows as near-duplicates.